An engineer at a language school is comparing ways to follow a single Zoom lesson. She asks which options deliver information about that one lesson alone, without traffic from every other class the school runs.

Two subscription types do so, according to "Retrieve Meeting Details and Subscribe to Events", a guide in the partner-built Zoom plugin for Claude in anthropics/knowledge-work-plugins. The Zoom Meeting SDK is meeting-specific and delivers only events for the joined meeting. RTMS, used for real-time media events, is also meeting-specific and delivers only events and media for a specific meeting. The guide classes webhooks, WebSockets and the Reports API as account-level. Her choice between the two depends on purpose: `zoom-rest-api` → `zoom-meeting-sdk` serves in-meeting participant events and real-time UI updates, and `zoom-rest-api` → `rtms` serves bot-based transcription, recording and AI analysis.